Nadia, who is launching a travel-planning startup, wants to follow her agent live from her own laptop, send it a note now and then, and approve its requests as they come up. For Claude Managed Agents, the `ant` command-line tool (version 1.32.0 or later) offers this for a session, meaning one run:

```bash
ant beta:sessions connect $SESSION_ID
```

The command follows the run live in her terminal, where she can send messages and answer tool confirmations. Adding `--web` opens the Console session viewer locally instead.

It needs an interactive terminal, so the launch-your-agent skill treats it as an optional step the founder runs, while scripts keep using the event stream or polling calls. Nadia's terminal also needs the same API key exported as `ANTHROPIC_API_KEY`, or an `ant auth login` into the workspace that the key belongs to.